**What a successful group member removal returns**

When a Claude Enterprise organization removes a User from an RBAC Group through the Claude API and the call succeeds, the HTTP status is 200. The body gives the group's ID, the User's ID and the type `rbac_group_member_deleted`:

```json
{
  "rbac_group_id": "rbac_group_012rppKaSVsmTo6NqRDXQXNF",
  "type": "rbac_group_member_deleted",
  "user_id": "user_01WxYzAbCdEfGhJkMnPqRsTu"
}
```

This body is a `BetaDeletedRBACGroupMember` object, the return type of the beta Remove RBAC Group Member endpoint. The RBAC Groups API is Enterprise-only, and groups with source type `"scim"`, provisioned by an identity provider, cannot have members removed this way.